**Q: Got a `uprof_` ID back, so the customer is good to go for EFS and I can move on to the Bedrock project, right?**

Not yet. Getting an ID means the user profile exists, but Anthropic has to approve it before you continue onboarding that end customer to Enterprise Frontier Safeguards (EFS) on Amazon Bedrock. Retrieve the profile and look at `programs.efs.status`; proceed once it is `active`. With the Anthropic Python SDK:

```python
import anthropic

client = anthropic.Anthropic()

profile_id = "uprof_011CZkZCu8hGbp5mYRQgUmz9"

profile = client.user_profiles.retrieve(profile_id)

print(profile.programs)
```

In the C# and Go SDKs the same field is written `Programs.Efs.Status`.